`anthropic[mcp]` is the Anthropic Python SDK with its `mcp` extra, installed together with the MCP SDK when you wrap a Model Context Protocol server as Claude Managed Agents (beta) custom tools:

```bash
pip install "anthropic[mcp]" "mcp>=1.24"
```

The version floor exists because `mcp` 1.24 renamed `streamablehttp_client` to `streamable_http_client`. Code that imports the newer name from `mcp.client.streamable_http` requires that release or a later one.